Telling a direct agent proxy rule deletion from a rejected provisioned credential takes a second record in the Claude Compliance API feed (`GET /v1/compliance/activities`). A DeleteAgentProxyRule call and a RejectAgentProxyProvisionedCredential, where an organization owner rejects a credential submitted through a provisioning link, both produce `ccr_agent_proxy_rule_deleted` with neither `deleted_with_profile` nor `cascade_trigger_credential_id` set. Look in the same batch for CcrAgentProxyProvisioningCredentialRejected (type `ccr_agent_proxy_provisioning_credential_rejected`) with a matching `rule_id`. Its presence marks the reject case.